The page-reading tool `web_fetch`, on self-hosted Claude Managed Agents, checks where a URL came from. It can fetch a URL that appeared in a user message, a custom tool result, a search result or a page fetched earlier. A URL that exists only in a system prompt, a file or an MCP tool result doesn't qualify. To make such a URL fetchable, send it in a user message.